**Looking up a single version of a skill**

When an application needs the record of one particular version of a skill on the Claude API, it sends a GET request whose path names the skill first and the version second:

```
GET /v1/skills/{skill_id}/versions/{version}
```

Both placeholders are path parameters of type string. This operation belongs to the Skills API, which is in beta, and its name in the Claude API is Get Skill Version.